**What's the catch with reducing round trips in a Claude agent loop? The options sound like pure upside.**

For an agent on the Claude API that makes many model calls in one loop, there are four levers: prefetch what the application already knows, return more per call, move steps into code, and use programmatic tool calling. Two of them carry a specific cost. Returning more per call, such as bigger pages of results from a search tool, adds input tokens. Prefetching, such as loading a user's open orders before the first model call, can delay the first visible output, which matters when someone is watching the response arrive. Time the changed loop beside the current one on the same tasks, and check quality on your eval.